**Any way to test an organization telemetry destination from the Anthropic Go SDK?**

Yes, there is a dedicated method for it: `client.Organization.TelemetryDestinations.Test`. Pass a context and the destination's ID as a string, and nothing else, since the method has no params struct. The SDK (anthropic-sdk-go) then sends POST /v1/organizations/telemetry_destinations/{destination_id}/test.

```go
// ctx is a context.Context; destinationID is a string
result, err := client.Organization.TelemetryDestinations.Test(ctx, destinationID)
if err != nil {
	return err
}
```

Watch the type of `result`. The call returns `(*anthropic.TelemetryDestinationTestResponse, error)`, which is its own response type and not the `*anthropic.TelemetryDestination` that `New`, `Get` and `Update` on the same resource hand back.